**Q: A lot of my clients hold alternatives. I figured Claude for Financial Advisors only deals with public stocks and funds. Is that the case?**

No. Anthropic's Claude for Financial Advisors includes connectors for alternative investments from CAIS and iCapital. The CAIS connector opens CAIS's alternative investment platform to advisors in Claude, so they can query fund data, review manager and fund performance, and see a client's public and private holdings together. The iCapital connector brings in a client's alternative investment holdings. Through it, advisors can view NAV (net asset value), commitments, unfunded capital, recent capital activity and performance, and more easily connect those insights to the client's broader portfolio.